**Which Unpaid Intern command fits the moment?**

This guide matches common situations to four commands of Unpaid Intern, a plugin on the Claude marketplace. Each command's scope is taken from the plugin's listing.

**You want to see the day ahead.** Choose `/briefing`. The listing sums it up as "The day: what needs you, the calendar, what you are waiting on, prep for tomorrow." It therefore looks at your own obligations and schedule, at items pending from others, and at preparation for the following day.

**You are finishing a session.** Choose `/close`. Its output is listed as "Day log, live threads, unfinished work, first move next session."

**You cannot decide between those two.** Both look forward, but at different things. The forward-looking part of `/briefing` is prep for tomorrow, while `/close` names the first move for the next session. The calendar appears only in the description of `/briefing`, and the day log appears only in the description of `/close`.

**The last answer did not make sense to you.** Choose `/bro`, which re-explains the last answer as if you had got lost.

**The trouble is a work tool, not the work.** Choose `/connect` in any of three cases: you want to connect another work tool, setup stopped partway and you want to continue from that point, or a tool won't connect and needs fixing.